**Q: Am I right that the oncall-kit example has just three levels of urgency for a finding?**

You are. The severity norms in the fictional examples/run1-webshop/ONCALL.md of anthropics/oncall-kit define three. A page goes out at any hour when checkout is down or degraded for real users now, meaning any row of the example's paging table is met. A business-hours ping covers milder cases, namely a single-processor oddity while failover is healthy, or trends that are elevated but still under threshold. Everything else becomes a line in the morning log. These norms are distinct from the company's incident severity levels, which the policy leaves to the company incident process.